**`Elicitation`, `ElicitationResult` and `UserPromptExpansion` matchers in Claude Code**

`Elicitation` and `ElicitationResult` are Claude Code hook events whose matcher filters on MCP server name. The values come from your own setup: they are the names of the MCP servers you configured, and both events accept the same ones. `UserPromptExpansion` also matches names that you supply, but its matcher filters on command name, meaning your skill or command names.